**Map, plan and scope: three components of FDE App**

The Claude marketplace listing for the FDE App plugin says that it works as a Forward Deployed Engineer inside a user's own Claude or Codex, where it maps a company's real operations, ranks what slows the company down, and plans, values and rolls out improvements. Three of its components carry much of that description, and the listing gives each a distinct set of outputs.

The **map** component describes how a company really runs. Its coverage includes the company profile, tools and data architecture, roles, workflows and step-by-step SOPs (standard operating procedures). It also covers interview plans and the intake of transcripts, documents and exports.

The **plan** component deals with what to change. It ranks pains around "the one constraint", drafts a Roadmap, and turns approved candidates into Projects. Approval is the stated condition for a candidate to become a Project. The component also sorts each step into one of six categories: remove, code, decision model, LLM (large language model), agent or person.

The **scope** component specifies a change and rolls it out. It produces Technical Scopes, which the listing describes as something a builder can follow. For anything with AI in it, scope produces eval plans, meaning plans for evaluation. Its remaining outputs are release gates, rollout and training plans, and checks after go-live.

Read together, the three descriptions move from recording current operations in map, to choosing changes in plan, to specifying and releasing them in scope.